A quick decision process still needs to leave a record and leave room for objections. In Model Context Protocol (MCP) groups, the record comes from a structure of announcements and deadlines, and the room for objections comes from blocking rights that remain available for substantive concerns. The default method that provides both is lazy consensus, according to SEP-2149, MCP Group Governance and Charter Template, a Final Process SEP created on 2025-01-15.